**Q: We key our `TeammateIdle` logs on `team_name` in the TypeScript Agent SDK. It's a required string, so it's safe to depend on, right?**

No. In `TeammateIdleHookInput`, the input for `hook_event_name: "TeammateIdle"`, `team_name` is still typed as a required string, but it has been deprecated since v2.1.178 and will be removed. What it carries is the session-derived team name. The other string on this input, `teammate_name`, has no deprecation notice. Move your logging off `team_name` so that its removal doesn't break your code.

```typescript
type TeammateIdleHookInput = BaseHookInput & {
  hook_event_name: "TeammateIdle";
  teammate_name: string;
  /** @deprecated since v2.1.178. Carries the session-derived team name; will be removed. */
  team_name: string;
};
```